**Q: I'm new to all this and just want something I can paste into a terminal. What's the curl command to pull up a Managed Agents session from Anthropic's API?**

Set two shell variables first: `SESSION_ID` with the session's ID and `ANTHROPIC_API_KEY` with your key. Then call the beta Get Session endpoint of the Claude API:

```bash
curl https://api.anthropic.com/v1/sessions/$SESSION_ID \
    -H 'anthropic-version: 2026-10-21' \
    -H 'anthropic-beta: managed-agents-2026-04-01' \
    -H "Authorization: Bearer $ANTHROPIC_API_KEY"
```

The key travels as a bearer token in the `Authorization` header. The other two headers pin the API version to `2026-10-21` and name the Managed Agents beta, `managed-agents-2026-04-01`. A 200 response contains the session as JSON.